A call-center supervisor relies on a wallboard that shows agent status, and lately it misses updates when agents change state. The developer who built it sees no `contact_center.user_status_changed` events arriving at those moments, and some engagement events seem absent too. When events like these appear missing, or a documented event name does not fire as expected in a given lifecycle, the Contact Center reference in the Zoom plugin, a partner-built Claude plugin, advises three checks. Listeners should be attached before the channel or session starts. Event coverage should be verified for the specific channel and engagement phase involved. Network and security layers should be confirmed not to be blocking webhook deliveries. The developer moves listener setup earlier in the startup code, checks coverage for the wallboard's channels, and asks the network team about blocked deliveries.